**Q: TypeScript Claude Agent SDK, `includePartialMessages: true`, structured output. I'm reading `text_delta` to get the JSON. Wrong event?**

Yes, wrong event. With partial messages on, the Claude Agent SDK delivers structured output through a tool call named `StructuredOutput`, so the JSON streams as that call's input. Look for `input_json_delta` deltas, which carry tool input, and read `partial_json`:

```typescript
if (message.type === "stream_event") {
  const event = message.event;
  if (event.type === "content_block_delta") {
    if (event.delta.type === "input_json_delta") {
      process.stdout.write(event.delta.partial_json);
    }
  }
}
```

Here `message` is an item from the `query()` loop. Other tools' inputs stream with the same delta type, so this check alone doesn't single out `StructuredOutput`. The chunks are also unvalidated; only the final `ResultMessage.structured_output` holds the validated result.